**A team behind our gateway says they can't use `"drop_block"` with Claude Fable 5.2. We validate requests against a fixed schema and discard anything unknown. What are we missing?**

Your list of known fields needs two additions: the request field `thinking.block_binding`, and the `thinking-binding-controls-2026-08-01` beta in the `anthropic-beta` header. Without them, users of the gateway can't choose `"drop_block"`.

That option matters on Claude API models with preserved thinking, Claude Fable 5.2 among them. When a caller's own code summarizes or cuts older turns, the thinking in the kept turns fails the prefix check, and `"drop_block"` is one of the two fixes. Add both entries together and pass them through as sent, since forwarding the setting after removing the beta header produces a 400 error.